Rule 0 of the funding-digest skill (S&P Global plugin, anthropics/financial-services) is to pre-validate all company identifiers before calling any funding tools. Every identifier is run through the tool `get_info_from_identifiers`, with all candidates batched into a single call, since the tool handles large batches well. Two things are checked in the response: whether each identifier resolved at all, and what its `status` field says. The skill says this single step prevents the majority of empty-result issues.